**Q: I coach students, and my impression is that induction and invariants rarely get anywhere on olympiad geometry. Does the math-olympiad plugin take the same view?**

A: It does. According to the solver heuristics file in Anthropic's math-olympiad plugin, the standard moves of induction, invariants and extremal choices are "often wrong-shaped for olympiad geometry", and they don't fit problems about circles, circumcenters and orthocenters. The file offers six replacements: coordinate bash, auxiliary points, power of a point, spiral similarity or rotation, inversion, and angle chasing. An auxiliary point is one that the problem doesn't contain, such as a reflection, a second intersection or the foot of a perpendicular, and the file says that finding the right extra point is often the key construction.